**Lab exercise: lowering the cost of a product-catalog app on Claude plan credits**

**Setup.** An online shop calls the Claude API from a Claude Console organization funded by the $100 USD monthly credit of a Claude Max plan. The app has three workloads:

1. A live chat widget that sends the same long store policy with every request.
2. A nightly job that rewrites product descriptions for the next morning.
3. A step that assigns each new product a category label.

**Task.** Pick one cost measure for each workload, and say where to confirm the result.

**Solution.**

*Chat widget.* Shoppers are waiting for an answer, so the requests stay immediate. The store policy is identical each time, which makes it the repeated context that prompt caching is meant for.

*Nightly rewrite.* Nobody needs the output until morning. Sending it through the Message Batches API, which suits work without an immediate deadline, costs 50 percent less.

*Category labels.* The app currently uses one model everywhere. Choosing a model that fits each task uses fewer credits, so the labeling step gets its own model decision.

*Measurement.* Two factors drive most of the monthly cost: the model in use and how often the application runs. Compare spend before and after the changes on the Cost page in the Claude Console (`platform.claude.com/spending/cost`), and check pricing for the models under consideration.

**Follow-up question.** Can the shop ignore its limits because included credits pay for the traffic?

**Answer.** It cannot. Rate limits and spend limits are unaffected by the credits, and usage they pay for counts toward the organization's monthly spend cap.